Claude Haiku 5.5 is the model that Anthropic describes as its "fastest, most cost-effective model" on the Claude Platform. Anthropic gives two uses for it. The first is real-time, latency-sensitive product experiences. The second is serving as a sub-agent inside a larger multi-model system, meaning a system in which several models work together.